Partway through quick setup of the Claude Code GitHub Action with `/install-github-app`, the work moves from Claude Code to the browser. A GitHub page opens, and you complete an installation there, allowing access to the repository you are connecting and granting a set of permissions in the process. Pressing Enter in Claude Code then resumes setup. The page that opened is github.com/apps/claude, home of the Claude GitHub App.